Giving a toolset's tools a shared rule about when calls may run is done at agent creation in Claude Managed Agents (beta). Find the toolset's entry in the agent's `tools` configuration and supply a small object whose `type` field names the policy. This Python fragment makes each call wait for your approval:

```python
"default_config": {"permission_policy": {"type": "always_ask"}}
```

Note that the policy is an object wrapped around the `type` value. The path where it sits within the toolset entry is `default_config.permission_policy`.